**Design note: making Claude's sublease summaries assessable**

*Problem.* Judging summary quality is hard. The Claude Cookbook's summarization guide gives two reasons: many different summaries of one document can be equally valid, and the importance of each aspect shifts with the use case.

*Stating what matters.* For sublease agreements, the Cookbook's index-summary prompt to `claude-sonnet-5-5` spells out the priorities. It names parties involved, property details, term and rent, responsibilities, consent and notices, and special provisions. Each aspect gets bullet points inside an XML header such as `<parties involved>`, and anything the agreement does not explicitly state is to be marked "Not specified". A reviewer therefore has six named areas to inspect in every summary.

*A spot check.* These summaries drive retrieval in the Summary Indexed Documents pattern, where summaries are ranked against a query before the top document is read in full. With three agreements and the question "What contract is for the sublessor Apex Innovations, LLC?", ranking by `claude-haiku-5-5` gave the correct document 8.0 and both others 0.0. In the clause extraction step, `claude-sonnet-5-5` noted that the question was in error, since the agreement names "Apex Innovations, Inc."

*Scaling beyond spot checks.* Trials like this one suit a Jupyter Notebook, which is a good starting point for prompt engineering. Larger datasets and a growing number of prompts call for tooling that scales, and the Cookbook uses the open source LLM evaluation toolkit Promptfoo for its summary evaluations. After an evaluation run has created some results, this command opens a dynamic view of them:

```
npx promptfoo@latest view
```